**A skill that loads in Claude Code can still be over a limit**

A skill with more than 32 KiB of frontmatter as JSON, or one that breaks a limit on scanned skills (under 55 seconds to return all files, no archives, compiled or minified code or system files, paths within 400 bytes and 10 segments), isn't caught by every test. Verifying those limits falls to the MCP server's developer whenever Claude Code skips them. It skips both sets for any server that was added directly, such as one added with `claude mcp add`.